# Recipe: a spreadsheet agent with the web tools switched off

**Goal:** define an agent in Claude Managed Agents (beta) that works on spreadsheets, uses one of your team's own skills, and has no `web_search` or `web_fetch`.

**Call:** `client.beta.agents.create` in the Python or TypeScript SDK, or `client.Beta.Agents.New` in Go. The SDK adds the `managed-agents-2026-04-01` beta header. The request body is:

```json
{
  "name": "quarterly-sheet-builder",
  "model": "claude-opus-5-6",
  "description": "Builds quarterly revenue workbooks.",
  "system": "You build and check spreadsheets.",
  "tools": [
    {
      "type": "agent_toolset_20260401",
      "default_config": { "permission_policy": { "type": "auto" } },
      "configs": [
        { "name": "web_fetch", "enabled": false },
        { "name": "web_search", "enabled": false }
      ]
    }
  ],
  "skills": [
    { "type": "anthropic", "skill_id": "xlsx" },
    { "type": "custom", "skill_id": "skill_abc123", "version": "1" }
  ]
}
```

**Steps**

1. Fill in the two mandatory fields. `name` takes between 1 and 256 characters. `model` here is a bare string; swap in an `{id, speed?, effort?, inference_geo?}` object if you need those options.
2. Add the optional text. You have 2048 characters for `description` and 100,000 for `system`.
3. Declare the agent toolset as one `tools` entry of type `agent_toolset_20260401`. Its `default_config` holds the default permission policy, and its `configs` list adjusts individual tools by name. The two `"enabled": false` entries disable the web tools.
4. List the skills. Type `anthropic` selects a skill from Anthropic, here `xlsx`. Type `custom` selects your own skill by ID, here `skill_abc123` at version `"1"`.